While clearing out test entries, Mei, a junior CRM administrator, ran a removal call against a real customer in HubSpot by mistake. She needs to know whether the record is gone for good.

That depends on which call she used. The hubspot-api reference in Anthropic's claude-tag-plugins repository describes two in the HubSpot CRM API. `DELETE /crm/v3/objects/{type}/{id}` only archives the record: it is a soft delete, and the record stays about 90 days in the recycle bin. `POST /crm/v3/objects/{type}/gdpr-delete` is a permanent GDPR delete and is irreversible. Its body is `{objectId}` or `{idProperty, objectId}`.

```
DELETE /crm/v3/objects/contacts/{id}          # archive, ~90 days in recycle bin
POST   /crm/v3/objects/contacts/gdpr-delete   # permanent, irreversible
```

Mei's script used `DELETE`, so the customer's record was archived to the recycle bin rather than erased.